# Continued turns and interrupted commands

A continued turn in Claude Desktop is one that the app resumes by itself in an SSH remote session: the Claude Code engine on the host ended mid-turn, so Claude Desktop started a fresh engine and told Claude to go on. Continuing does not guarantee a clean state. Any command that was cut off when the old engine ended, a migration or a delete for example, may be half done, or it may still be running somewhere Claude Desktop can't see. Claude can also start that same command again.